**Truncated reports slipped into our "done" table**

*Funny one. Our pipeline marks every successful Claude batch result as final, which worked for ages. Since enabling Resumable Messages, a few incomplete reports are getting through. No errors anywhere!*

That shortcut no longer holds. With Resumable Messages (beta) in the Message Batches API, a request that paused before Claude finished its turn is reported among the `succeeded` results. Inspect each message's `stop_details` before you mark it final:

```json
"stop_details": {
  "resumption": { "type": "available", "token": "Er0BCkYIBxgC..." }
}
```

When `resumption` is present and `type` is `available`, the request paused, and `token` holds the resumption token for continuing it in a new batch. A request can also stop early with no token, so a missing token doesn't prove that the turn finished either.